**Checking an incoming webhook from Zoom Scribe**

To verify a webhook, a server integrating Zoom Scribe works with a signature header and a timestamp header. The signature header is `x-zm-signature`, the timestamp header is `x-zm-request-timestamp`, the algorithm is HMAC-SHA256, and the prefix is `sha256=`. The Zoom plugin for Claude lists these details in its Scribe samples validation as confirmed by Zoom's official quickstart, zoom/scribe-quickstart.